# Decision Guide: Is the Zoom Video SDK for Unity a Fit for Your Project?

A team considering Zoom video inside a Unity application can test the idea with four questions. The answers below come from the Unity Video SDK skill of the partner-built Zoom plugin, a Claude plugin in Anthropic's knowledge-work-plugins repository on GitHub.

**Does the work match the skill's scope?** The skill applies when a team is bringing the Zoom Video SDK wrapper into a Unity project, creating custom in-scene video interaction, or connecting session lifecycle and participant events to the Unity game loop and UI.

**Can the team supply the prerequisites?** Three things are needed: a Unity project with the packaged `ZoomVideoSDK.unitypackage`, a backend token endpoint, and platform-specific permissions for the microphone and camera on the target builds.

**Does the design accommodate the session flow?** The skill's primary path runs in this order:

1. A short-lived Video SDK token is generated by the backend.
2. Wrapper objects and event bindings are initialized in Unity.
3. Unity joins the session using a session name and user identity.
4. SDK callbacks drive Unity's updates to the scene and UI.
5. Unity leaves the session and cleanly disposes of wrapper resources.

**Does the project depend on matching native platforms?** Here the skill urges caution. The Unity wrapper's version may lag behind the native SDK versions. If the plan includes a promise that the Unity build will do what native platforms do, the skill says to validate feature availability before making that promise.